**The connection test in Claude Desktop on 3P is green. Does that prove our launcher's credential works?**

It proves nothing about the launcher. The connection test, the Claude tab and session titles all bypass the corporate launcher and use the credential stored in Claude Desktop's configuration. Code sessions started through the launcher depend on a credential that the launcher itself supplies.

To test that one, start a Code session and send a message. Seeing the session open isn't enough, because it starts even when no credential was set. The failure shows up in the replies: each one fails with a message that Claude Code has no working credentials.